**`mcpFileUploadsEnabled` and `mcpFileDownloadsEnabled`**

`mcpFileUploadsEnabled` and `mcpFileDownloadsEnabled` are two keys that Claude Desktop v19.28495.1 (2026-12-15) added for third-party (3P) deployments. Both are off by default. They let Claude send a session's files to the `http` servers in `managedMcpServers` and save the files that those MCP servers return. SSH and WSL sessions are excluded. Each key covers all of the `http` servers in that list, so an administrator should trust every one of them before turning a key on.